One team might point its readable Transcripts and its Safety Cases at its own bucket, while another team decides not to. Both decisions are valid under the Enterprise Frontier Safeguards (EFS) beta, provided each workspace keeps Sealed Safety Data (encrypted prompts, responses, and model reasoning) in a customer-owned bucket. This mix of a mandatory part and an optional part is the rule on Claude Platform.